**Will my cache settings survive a resend?**

Mostly. When earlier turns of a Claude message thread (beta) have to travel to the API again, for example in a replay or on a fork's first turn, the newest messages, `system`, `tools` and the top-level `cache_control` arrive as you wrote them. Breakpoints set with `cache_control` on the older turns are omitted. For async tools, a replay repeats both a `tool_result` marked `status: "running"` and a later block for that call in their original form. This is the behavior of the SDK thread helper.